**Signing in to managed Claude Desktop with an outside account**

A managed computer's Claude Desktop policy can name an organization through the `forceLoginOrgUUID` key. Suppose a member of a Claude Enterprise organization that runs Cowork (local mode) under the HIPAA configuration signs in with an account that doesn't belong to the named organization. Claude Desktop then shows the message "This account is not approved by your enterprise admin".